Subtracting `thinking_tokens` from `output_tokens` in a Claude API response's `usage` object doesn't always leave just the final answer. One kind of output adds its entire length to `output_tokens`, the billed total, while contributing nothing to `thinking_tokens`, the thinking share. That output is progress updates, so whenever a response has them, they fall within the non-thinking remainder.